`external_user_details` is an object inside the example response of the Claude API's Get User Profile endpoint, which fetches the record of an entity a platform serves. It holds seven fields: `account_status`, `country`, `email_hash`, `entity_type`, `name_hash`, `onboarded_at` and `reference_id`. In the example both hash fields are null and `onboarded_at` is a timestamp.

```json
"external_user_details": {
  "account_status": "active",
  "country": "US",
  "email_hash": null,
  "entity_type": "business",
  "name_hash": null,
  "onboarded_at": "2024-11-02T08:15:00Z",
  "reference_id": "user_12345"
}
```